**A 2560x1440 capture that exactly fills the budget**

At 92 × 52 = 4784 visual tokens (`ceil(width / 28) * ceil(height / 28)`), a 2560x1440 capture lands right on the token cap of Claude 4.7 and later models, and its long edge is under their 2576 px cap, so the Claude API leaves it unresized. Any other Claude model allows only 1568 px and 1568 tokens and would downscale it. Code that assumed the smaller caps for a Claude 4.7 call would stretch coordinates that were already correct, with no error raised. The two sets of caps are called the high-resolution tier and the standard tier.